`modernize-verify <name>` is the proof step of the Code Modernization plugin for Claude Code. It runs after a build, ideally in a fresh session, and redoes the work instead of trusting the notes the build left behind. The plugin's README gives the reasoning: modernization fails quietly, since new code passes the tests someone wrote and differs on inputs nobody thought of. The proof is therefore built from evidence a script can check, not from the model's opinion.